**Q: I'm pretty new to Terraform and I'm managing a Slack channel for Claude Tag. If I want to see which workspace a setting traces back to, which field would show me that, and what does the value look like?**

Look at the `slack_workspace` level inside `sources`. On the Anthropic Terraform provider's `anthropic_beta_claude_tag_slack_channel` resource, `sources` is a read-only attribute that reports the settings level each setting comes from. Its `slack_workspace` level has a String attribute named `slack_workspace_id`. That value is the workspace's identifier, and it begins with `slws_`.

For whether Claude is on, and for the environment that Claude's sessions run in, the paths are:

```
sources.enabled.slack_workspace.slack_workspace_id
sources.environment_id.slack_workspace.slack_workspace_id
```

Read-only means that you read this value from the resource and do not set it in your configuration.